The live reporting dashboard is the third Claude Cowork workflow listed for Anthropic's on-demand webinar "How Anthropic's marketing team uses Claude Cowork", after a morning briefing and a Google Ads search term audit. Anthropic describes it as a live dashboard that a team opens instead of re-pulling numbers, and it has drill-downs by channel. Austin Lau of Anthropic's growth team presents the demo.